The plain Fable session is one of the setups that the authors of the pull request review crew in claude-quickstarts measured on 98 pull requests. It fixed 55.0 of 73 known bugs and 110.0 other real faults, at $1.39 a pull request. That is a few more known bugs than the default Balanced setup, which fixed 52.7. The authors still did not make it the default, because Fable's model calls are kept at least 30 days.